Getting rid of custom system prompt text in Claude Code takes more than leaving the flag off the next command. A conversation first launched with, say, `--append-system-prompt` has its full prompt recorded in the session, and by default that copy is what later requests send. Two events make the omission count: compaction of the conversation, or the start of a new one. Until either happens, returning through `--resume` or `--continue` with no prompt flags still applies the earlier text.